`manifest.py` is the module of `commerce_common` that resolves a Managed Agents manifest. It is run by the script `scripts/deploy_managed_agent.sh`. The package belongs to Anthropic's GitHub repository anthropics/commerce-agents, where Managed Agents is one of three ways the shopping agent and the merchant agent run, the others being the Messages API and the Claude Agent SDK.